**What a blocked fallback attempt consumes**

If the requested model declines a Claude API request and a rate limit then stops the fallback model's attempt, what has been used up? The declining model's attempt ran, so it counts against that model's own limits. The blocked attempt consumed zero tokens but still registers as a single request. Had the fallback model run, its attempt would have counted against its own limits. This is the rate-limit accounting of server-side fallback (beta).